By default, nobody is consulted before Claude's browser calls run in the beta browser toolset of Anthropic's Python and TypeScript SDKs. A developer who wants a yes-or-no check can add a single function that the SDK runs each time a call is about to execute. A false result (`False` in Python, `false` in TypeScript) blocks that call, and a true result (`True` or `true`) permits it. The function sees all such calls, so it can approve some outright and ask a person about others. It is passed to the toolset as `confirm`.